A dynamic workflow in Claude Code begins with Claude planning dynamically from the user's prompt, breaking it into subtasks, and fanning the work out across subagents running in parallel. Results are checked before they are folded in, and the user gets a single, coordinated answer. Agents approach the problem from independent angles, other agents try to refute what they found, and the run keeps iterating until the answers converge. Anthropic says this is how a workflow reaches results a single pass can't.